The MCP Infrastructure Working Group, the Model Context Protocol group that builds shared infrastructure and automation, took its first priorities from its founding discussion. They are access and account provisioning, organization invitations, planning and voting tools, meetings, and Discord notifications and MCP bridges. Tasks, owners, dates and progress are to be tracked on a shared GitHub Project board, which the charter says will be linked once it has been created.